The Claude Academy course on giving Claude the right context includes lessons on long-running agents. Someone who finishes it can keep an agent going through many turns without exhausting the room in Claude's context window, the token-limited space that each new turn adds to. These agent lessons assume familiarity with tool calls and the agent loop, topics taught in Claude Platform 101.